**What is the Bio Research plugin in the Claude marketplace for?**

Bio Research is a plugin, listed in the Claude marketplace, that connects Claude to preclinical research tools and databases. Its stated purpose is to accelerate early-stage research and development (R&D) in the life sciences. The listing names three kinds of work that those tools and databases cover: literature search, genomics analysis and target prioritization. The intended users are life science researchers. In practice, the plugin gives them one place to search biomedical literature, analyze single-cell and sequencing data, explore drug target databases and browse clinical trial registries. It is installed from its marketplace page through the "Add to Claude" link.